**A 400 error from mismatched agent and advisor models**

Updating an agent to a newer Claude model can fail with a 400 error when the agent consults a second model that isn't a valid partner for the new one. In Claude Managed Agents, a beta feature, that second model is called the agent's advisor. Because the pair must be valid once the update is applied, the fix is one request that carries both changes: the agent's new `model` value and a different advisor model that pairs with it.